**Q: Checking my memory on `docx` page setup: 1440 is one inch of margin? And where do landscape and Roman-numeral page numbers go?**

Your memory is correct. Margins are measured in DXA (twentieths of a point), and 1440 DXA equals 1 inch. Margins, orientation and page numbering all live under `properties.page` of a document section, as the `docx-js.md` tutorial in the resume-generator demo of anthropics/claude-agent-sdk-demos shows:

```javascript
const doc = new Document({
  sections: [{
    properties: {
      page: {
        margin: { top: 1440, right: 1440, bottom: 1440, left: 1440 },
        size: { orientation: PageOrientation.LANDSCAPE },
        pageNumbers: { start: 1, formatType: "decimal" }
      }
    },
    children: [/* content */]
  }]
});
```

For Roman numerals, change `formatType` to `"upperRoman"` or `"lowerRoman"`. Letters are available as `"upperLetter"` and `"lowerLetter"`.